A consultant evaluating AI tooling for a machine shop wants to know one thing before she recommends anything: when an operator says "yes," what exactly has been authorized, and is that answer the same in quoting, maintenance and reporting? For the Claude for Manufacturing plugin, published in the GitHub repository anthropics/claude-plugins-official, a single file answers it: `plugins/claude-for-manufacturing/shared/approval-gates.md`. The file is shared across the plugin, and every skill that has a gate (a point where work pauses for a person's approval) follows it. The plugin's underlying rule is that nothing is applied, sent, written or published without a yes, and this file defines where the edge of that yes lies. She should also note that the plugin's README calls it a reference implementation, not actively maintained or monitored, and provided AS IS without warranty.